The `text` value in the response to a prefilled Claude Messages API request holds only what the model added. A prefill is a developer-written `assistant` message at the end of `messages`, accepted by Claude 4.5 and earlier models that aren't retired on the platform in use. When Claude Opus 4.5 (deprecated on Anthropic-operated platforms) gets the prefill `The answer is (`, the content block looks like this:

```json
{
  "type": "text",
  "text": "C"
}
```

The calling code puts the prefill in front of `C` to rebuild `The answer is (C`.